# Troubleshooting: a Claude Code Remote Control session lost its connection

Remote Control links claude.ai/code or the Claude mobile app to a Claude Code session running on your own machine. This entry covers interactive terminal sessions.

**Symptom: no `/rc` indicator is visible.** A connected session shows `/rc` in the footer, as a link to the session on claude.ai. Its absence doesn't prove a failure. With fullscreen rendering you have to scroll to the top of the conversation to see it, and a terminal too narrow to fit the indicator hides it.

**Symptom: the indicator shows a failure.** Read the reason first. Claude Code puts it in a notification and adds it to the conversation. The usual fix is to reconnect:

```text
/remote-control
```

Three reasons report that the session changed somewhere else, and they need a decision before you reconnect:

| Reason | Meaning | Action |
| - | - | - |
| Another connection took over this session | A different device or Claude Code session holds it | Run `/remote-control` only to take it back |
| This session was ended or archived from another device or app | It was closed remotely | Run `/remote-control` only if you want it back; an archived session gets reopened |
| The server no longer reports this session | It may have been deleted from another device or app | Consider whether it was deleted elsewhere |

**Symptom: a dialog says `Remote Control isn't connected.`** Do the step that the dialog names, for example running `/login`, or selecting **Continue** and trying again.

**Symptom: the earlier remote session was archived after reconnecting.** This is expected if compaction rewrote the conversation, or you switched conversations with `/resume`, between the failure and the reconnect. Claude Code archives the server session it had been using, and you can find it among your archived sessions at claude.ai/code.